If a Windows user finds that a file referenced from CLAUDE.md never reaches Claude Code's context, backslashes between folder names are one cause: a path written that way isn't loaded. Use forward slashes between folders instead, drive letter included, as in `@C:/Users/me/docs/api-conventions.md`. This rule applies to the `@path` import syntax that CLAUDE.md files use to pull in additional files on Windows.